**I've got hours of footage and I want something short and vertical for social. Can Cardboard help?**

According to its Claude marketplace listing, yes. Cardboard, an AI video editor that works in the chat, is described as able to pull highlights from hours of footage. The listing also says it can cut a long video down to its best moments and turn it into a vertical Reel, Short or TikTok. You describe the video you want, watch the edit Cardboard produces in the chat, and change it before you export.